**Q: What branch name and commit message does a StockPilot workshop submission use? Also, I can't push to anthropics/cwc-workshops.**

The submit-solution skill, an instruction file for Claude in the GitHub repository anthropics/cwc-workshops, gives these commands for its commit-and-push step:

```bash
git checkout -b solution/<their-name-or-handle>
git add agent-decomposition/agents/starter/agent.py
git commit -m "Workshop solution: <subagent approach>, <score>%"
git push -u origin solution/<their-name-or-handle>
```

The branch is named after the attendee, and Claude is to ask for a name or handle if it doesn't have one. The file added is the starter agent, and the commit message records the subagent approach and the eval score. Attendees without push rights to `anthropics/cwc-workshops` fork the repository first with `gh repo fork --clone=false` and then push to their fork.